**How to Run and Adjust the Code Review Plugin**

These steps cover Code Review, the Claude marketplace plugin that reviews GitHub pull requests (PRs) automatically.

**Step 1: Check that the pull request is eligible.** The plugin filters out pull requests that don't need review. It automatically skips any that are closed, in draft, automated, or already reviewed, so running it on one of those does not produce a review.

**Step 2: Launch the review.** On any PR branch, run the command:

```
/code-review
```

This starts the full automated review. The plugin analyzes your changes, scores the potential issues it finds, and posts actionable feedback directly to GitHub.

**Step 3: Follow the links in the comments.** Posted comments carry direct GitHub links. The links use full SHA hashes, the identifiers Git gives to commits, together with line number ranges. Opening a link takes you to the exact code that the comment is about.

**Step 4: Change the settings if needed.** Two things can be customized, and both are changed by editing the command configuration:

- The **confidence threshold**, which is the cutoff on the plugin's confidence scale that decides which findings are posted as comments.
- The **focus areas** of the review, namely security, performance and accessibility.

A team that wants attention on how fast its code runs, for example, would edit the command configuration to focus on performance and then run `/code-review` on the PR branch as before.